**Can diffing against last week's run tell me which controls the Compliance API's Security posture response left out?**

Only partly. The response never names the controls that it omits. If you kept the organization's earlier responses, comparing `id` values reveals any control that was listed before and is absent now. In Python, with two parsed responses:

```python
before = {c["id"] for c in last_week["controls"]}
now = {c["id"] for c in today["controls"]}
dropped = before - now
```

The comparison has a blind spot: a control that no response has ever listed won't turn up in `dropped`, however many runs you keep. Whether or not you detect an omitted control, do not count it as Passed.